**Q: I pushed our managed profile a few minutes ago, yet one machine still shows the "Use your Claude API account" option in Claude Desktop. Shouldn't the profile block that immediately?**

It blocks it from the next launch. Claude Desktop doesn't offer or accept the Claude API account sign-in on a device where an MDM profile, a registry policy, or the root-owned configuration file on Linux manages the configuration. A profile only takes effect the next time the app launches, though, and until then a running app can still offer and accept that sign-in.

Relaunch Claude Desktop on that machine. The block also requires that the profile really manages the configuration, which you can confirm when **Developer > Configure Third-Party Inference…** opens read-only.